An analytics platform has raised a health warning on a fund that Omar's client holds. He wants it in front of him at the meeting without the prep doc reading as though someone had decided to sell. The `/pre-meeting` skill in Anthropic's Claude for Financial Advisors plugin lets a platform's flag (fund health, a risk flag) or fund idea appear, but only worded as something to discuss. It is never worded as a move on the holding, which rules out review, swap, trim and sell.

Wherever the item appears, in the agenda, the talking points or the draft action items, it is marked †. One line goes under that part of the doc, with the platform's name filled in: "† flagged by [platform] for discussion; not a recommendation". Omar makes any recommendation himself.